A lower compaction trigger, the prompt size at which the Messages API summarizes a conversation, sharply reduced cost on Claude Haiku 5.5. Anthropic measured 45-request sessions with a 5,000-token system prompt, 10,000 tokens of filler text per user turn, one-word replies and the 5-minute prompt cache. At list prices, a session cost $0.729 USD with no compaction, $0.272 USD with the default 150,000-token trigger, $0.082 USD at 90,000 tokens, and $0.075 USD at 50,000 tokens.